An event from last week can still be logged under its real date, since today's date is only the default and the user may override it. Alongside the date, each entry carries a single narrative paragraph covering three things: what happened, its meaning and any immediate implication. Both rules belong to `matter-update`, the skill for logging matter developments in the claude-for-legal litigation-legal plugin.